**Scrollback disappears after `claude attach`, even with `--ax-screen-reader`. Bug?**

It's a known limitation. Claude Code's screen reader mode normally prints scrolling text and leaves it in your terminal's scrollback for your screen reader's review commands. Attached background sessions are the exception. Whether you attach with `claude attach` or from agent view, Claude Code enters the terminal's alternate screen, and that screen has no native scrollback.

Other attached sessions behave the same way, so screen reader mode isn't causing it; this behavior simply hasn't been adapted for the mode. To leave the alternate screen, press Left Arrow on an empty prompt, or Ctrl+Z if a dialog has focus.